Amara is designing a warehouse table for her company's daily Claude adoption numbers and must decide which columns may be empty.

Get Activity Summaries (`GET /v1/organizations/analytics/summaries`; Claude Enterprise plan, `read:analytics` key) answers a successful request with status 200 and a JSON object holding a `data` array and a `next_page` field. Each `data` object summarizes one day: `starting_at` and `ending_at`, `assigned_seat_count`, `pending_invite_count`, daily, weekly and monthly active-user counts and adoption rates, plus per-product counts for Cowork, Chat and Cowork unified, chat, Claude Code, Claude Design, Claude Tag, Claude in Office and Claude Science.

Among the per-product counts, only Cowork's, such as `cowork_daily_active_user_count`, are always present as numbers. The others are optional and may be omitted or null, so their columns should allow empty values. Seat, invite and adoption-rate columns need the same allowance, since they are null on responses scoped to an RBAC (role-based access control) group.